**Is `stop_reason: "refusal"` an Opus-only thing? We mostly run Haiku and Sonnet on the Claude API, so I skipped handling it.**

Add the handling, because refusal responses aren't limited to Opus. On the Claude API, a refusal is a 200 response with `stop_reason: "refusal"`, and twelve models support it:

| Family | Model IDs |
| --- | --- |
| Haiku | `claude-haiku-5-5` |
| Sonnet | `claude-sonnet-5-5`, `claude-sonnet-5-6` |
| Opus | `claude-opus-5`, `claude-opus-5-5`, `claude-opus-5-6` |
| Fable | `claude-fable-5`, `claude-fable-5-1`, `claude-fable-5-2` |
| Mythos | `claude-mythos-5`, `claude-mythos-5-1`, `claude-mythos-5-2` |

If your Haiku and Sonnet traffic goes to `claude-haiku-5-5`, `claude-sonnet-5-5`, or `claude-sonnet-5-6`, your code should read `stop_reason` on those responses too.